A birdwatching community's PHP site lets members upload sightings, and a volunteer developer is wrapping each encoded photo in an object for Claude. She has seen two styles of creating that object in snippets from teammates and asks which to put in the project's style guide.

Both styles are valid in the Anthropic PHP SDK, whose value objects, such as `Base64ImageSource`, can be initialized in two ways. The recommended one is the static `with` constructor, which takes named parameters. In the form below, `...` stands for the remaining named parameters:

`Base64ImageSource::with(data: 'U3RhaW5sZXNzIHJvY2tz', ...)`

The SDK also provides builders, which start from `new` and set a field through a method:

`(new Base64ImageSource())->withData('U3RhaW5sZXNzIHJvY2tz')`

Her style guide can make the static `with` constructor the standard for new code, and existing builder-style code remains a supported way to create the same kind of object.